A sales operations admin built several prospecting campaigns in Common Room and now wants to know which ones a team worked and how many of its reps use the tool at all.

The manager-report skill in the Common Room plugin, from Anthropic's knowledge-work-plugins repository, treats these as two queries. For plays, which are stored as segments, Claude runs `records` by `["segment"]` with `repMetrics: ["recordsActioned"]` (or sequence sends), sorted descending with limit 10. It then runs `records` by `["segment","rep"]` with `segmentIds` for the top 3. A null segment means work outside any play.

For adoption, Claude queries `repsActive` and `repCount` with `groupBy: []`, per team. These give the reps with any action or page view and the reps covered. Adoption has no per-rep grouping, so a single rep is queried with `memberIds`.